An Enterprise member may find Claude Code cloud scheduled tasks, a research preview feature, out of reach even though the organization-wide toggle is on. If the organization controls that person's access through custom roles, the role is the next thing to check. An Owner resolves it by going to **Organization settings > Roles**, opening the role's **Remote sessions** section, and adding the scheduled tasks permission.